Forty build machines at a robotics startup run Claude Code unattended, each getting its credentials from a small script that produces an API key. Hana, who looks after them, restricted models in the admin console and wants to know whether those machines are covered.

She shouldn't count on it. Delivery from the admin console, known as server-managed settings, requires the session to fetch the settings with an eligible login to the organization or with an OAuth token issued for that organization. Hana's fleet authenticates with API keys, which she generates through an `apiKeyHelper` script.

For fleets that use API keys, whether the keys are configured directly or generated by `apiKeyHelper`, the `availableModels` allowlist should arrive through MDM or managed settings files. Hana can deploy a file like this to each build machine:

```json
{
  "availableModels": ["sonnet", "haiku"]
}
```